# Worked Example: An Art Print Shop Built with Hostinger Horizons

Hostinger Horizons is Hostinger's AI website builder, powered by Claude. Dainius Kavoliunas, its Head of Product, calls its promise "no code, no wait." Anthropic's case study, which names no Claude model version, describes a freelance graphic designer whose project illustrates the first steps of the workflow.

1. **Describe the idea.** Users start in their own words. The designer, who had been frustrated by restrictive e-commerce platforms, asked for a clean, minimalist portfolio site with a shop section for art prints, categories for different sizes and a checkout.
2. **Receive the site.** In Horizons, Claude interprets such a description and produces the codebase, layouts, professional copy and SEO (search engine optimization) structure from a single API call. Within minutes, Claude helped Horizons generate a fully functional e-commerce site for the designer, with a product gallery and an integrated payment gateway.
3. **Iterate.** Any user can keep refining the result with the Horizons agent.
4. **Publish.** Once satisfied, a user puts the website live with a single click.

Store backends in Horizons rely on an e-commerce engine that Hostinger built itself and integrated with Claude. It takes care of functions such as inventory, order management and secure payments. The case study credits this pairing with making Horizons the first AI-powered coding tool to include online store functionality.

Kavoliunas summarized the designer's outcome this way: "This user was able to launch their business in a single afternoon, saving what would have been thousands of dollars and weeks of work with a traditional developer."